Calling `System.out.println(event)` in a demo for a gardening-advice app prints whole event objects, when the audience should be reading what the agent said about tomato blight.

A Claude Managed Agents session emits several event variants, and the agent's words arrive in agent message events. With the Java SDK, test the variant with `isAgentMessage()`, convert it with `asAgentMessage()`, and walk the blocks in `content()`. Each block's `text()` is optional, so `ifPresent` prints only those blocks that hold text.

```java
try (var stream = client.beta().sessions().events().streamStreaming(session.id())) {
    for (var event : stream) {
        if (event.isAgentMessage()) {
            event.asAgentMessage().content().forEach(block -> block.text().ifPresent(textBlock -> System.out.print(textBlock.text())));
        }
    }
}
```

Looping over the stream directly requires Java SDK 3.3.0 or newer. A complete loop also handles paused tool calls and idle status events.